**Reading the message before changing a cap**

Owen handles billing for a design agency, and his chat fills with "Claude Code says I hit a limit." He used to guess which cap to raise. He now asks for the exact text, because Claude Code's spend limit message names the limit that blocked the request. The message appears on plans with included usage when a request needed usage credits and those credits reached a spend limit. After `You've hit`, the wording can be:

- `your monthly spend limit`
- `your individual spend limit`
- `your org's monthly spend limit`
- `your team's shared budget`
- `your channel's monthly spend limit`

Organizations with usage-based billing see `usage limit` in place of `spend limit`, as in `You've hit your individual usage limit`. On Team and Enterprise, someone who manages billing increases the limit in **Organization settings > Usage** on claude.ai.